**Batch requests to Claude Sonnet 5.6**

Batch requests sent to Claude Sonnet 5.6 must be limited to 128,000 output tokens. Applying that limit is a step on the migration checklist for four starting models: Claude Sonnet 5.5, Claude Sonnet 5, Claude Sonnet 4.6, and Claude Haiku 5.5. If your batch code comes from one of them, look for requests with a larger output limit and lower it.